**Q: I have a pile of handy prompts for all sorts of tasks. Should I just load every one of them into my MCP server?**

Be selective. The prompts in an MCP (Model Context Protocol) server, which are the pre-built instructions clients can use in place of their own wording, should meet three standards: high quality, well tested, and relevant to the server's overall purpose. Relevance is the test that a grab bag of unrelated prompts would fail. A server that specializes in document operations is a natural home for formatting prompts, such as one that rewrites a document in Markdown, because that task matches what the server does. Keep the prompts that fit your server's domain, and test them, for example in the Prompts tab of the MCP Inspector.